A detection engineer sees a missed phishing email and is tempted to write a rule that blocks that exact message. Anthropic's case study on Doppel explains why Doppel asks more of this step. In a self-healing detection system, one that learns from its misses, diagnosis carries the highest bar for accuracy. The same request to share a document could be routine collaboration or an impersonation attempt, and whatever the model decides gets distilled into the rest of the pipeline. A wrong call therefore costs the most here. The model has to read the miss together with the classifier's reasoning, then work out the general principle behind it instead of writing a rule around that one email. Doppel uses Claude models for this diagnosis.